Claude notifies users about limits in two situations. The first is when a user has reached their usage limit, such as the session-based limit on the free Claude plan. The second is when the prompt, meaning the message sent to Claude, exceeds the available context window. The Help Center article "How do usage and length limits work?" gives more information on both kinds of limit.